**Q: I've been rewording my instructions for days and my results barely move. Does Anthropic say anything about what tends to help most, and does made-up test data have anything to do with it?**

The Claude Cookbook notebook "Generate synthetic test data for your prompt template" (August 16, 2024, with its model set to `claude-sonnet-5-5`) says that giving Claude examples is perhaps the best way to improve its performance. These are multishot examples, made of input/output pairs. Synthetic data connects directly to this: the notebook describes generating realistic inputs as half the battle in getting ideal input/output pairs. It has Claude produce those inputs for your prompt template's variables, and each input then needs an ideal output paired with it to make a complete example.